The Claude Tag Datadog connector reaches new and existing threads differently. A new thread in a channel where the connector is on picks it up on its own, with no extra step. In a thread that already existed when the connector was added, ask Claude to use the service by name, which here means mentioning Datadog in the request.